Pasting a season's worth of harvest logs into a prompt has become the daily routine for the developer of a vineyard management tool. The agent is meant to analyze the logs as a data file, and the pasted text keeps losing its columns.

With Claude Managed Agents, such a file can be supplied as a session resource, meaning something attached to a session for the agent to work with. The first step is getting the file onto Claude Platform, which is the job of the Files API Upload operation. Over HTTP it is `POST /v1/files`. In the beta SDK, in TypeScript syntax, it is:

```ts
const uploaded = await client.beta.files.upload({ file });
```

Once uploaded, the log is among the account's files, which an unfiltered `GET /v1/files` lists. When a log is superseded, `client.beta.files.delete(id)` (`DELETE /v1/files/{id}`) removes it.